Hands off is the rule for the organization folder in a Google Cloud Storage bucket connected as customer-owned storage under Enterprise Frontier Safeguards (beta). That folder takes its name from your Anthropic organization ID, and you shouldn't delete, move or edit its objects, nor upload new ones. Response files from your team are the one permitted addition, and their place is under `review-responses/` within the folder.